The operations head of an online retailer faces an overhead bill above plan, made up of rent, a severance payment, shipping, a conference and more. There are no units or prices to compare, so he needs another way to sort the overspend.

The variance-analysis skill in Anthropic's finance plugin (repository anthropics/knowledge-work-plugins) uses spend category decomposition for operating expenses when price/volume is not applicable. Actual OpEx minus budget OpEx is divided into six categories:

1. Headcount-driven costs: salaries, benefits, payroll taxes, recruiting.
2. Volume-driven costs: hosting, transaction fees, commissions, shipping.
3. Discretionary spend: travel, events, professional services, marketing programs.
4. Contractual/fixed costs: rent, insurance, software licenses, subscriptions.
5. One-time/non-recurring items: severance, legal settlements, write-offs, project costs.
6. Timing/phasing: spend shifted between periods vs plan.

His rent is contractual/fixed, the severance is one-time, shipping is volume-driven, and the conference is discretionary.